Client authentication must be set up on a Linked billing app (Claude Platform OAuth, beta), or you can't publish it. Redirect URIs are the second check: each belongs on the homepage's hostname, minus any leading `www.`, or on a subdomain of it. Local ones on `localhost`, `127.0.0.1`, or `[::1]` are exempt. The rule also lifts when domains your organization has already proven cover the homepage and every redirect URI that isn't local.